The onboarding checklist at a music-catalog tagging company includes the step "confirm the storage location when creating the workspace." It was written for the first-party Claude Console, and a new hire deploying on Claude Platform on AWS asks what to do with it.

The step refers to workspace geo, the half of data residency that governs where data is stored at rest and where endpoint processing such as image transcoding and code execution happens. On Claude Platform on AWS, workspace geo is not configurable, whether the workload uses the Messages API or Claude Managed Agents. Managed Agents sessions on that platform run with workspace geo `"us"`, which is currently the only workspace geo available.

The new hire can drop the step. The separate setting `inference_geo`, which controls where model inference runs, remains available there on supported models such as Claude Opus 5.5.